Reviewers in Enterprise Frontier Safeguards (beta) often need to know who sent a message that appears in a Safety Case. The `user_id` that your application passed in the Messages API `metadata` parameter is carried into the message's Transcript, its readable JSON copy, as part of `request`. The sending workspace is recorded too, as a UUID and not as the `wrkspc_` ID, so a lookup keyed on `wrkspc_` values won't match it. A message naming no workspace gets `null` there. The field holding that UUID is `workspace_uuid`.